`disableBypassPermissionsMode` is a boolean managed-configuration key of Claude Desktop on 3P (third-party mode), available since version 1.46388.1. It removes the bypass permissions mode from both Code sessions and tasks, so Claude always follows the permission policy. The key is off by default, and the app lists it under the name "Disable bypass permissions mode."

```json
{
  "disableBypassPermissionsMode": true
}
```